To learn why a Claude Enterprise MCP tunnel client on Docker Compose never connects, work in the deployment directory of the install. A container that isn't running is diagnosed from its log: run `docker compose logs tunnel-client` and match the message against the list of tunnel client errors. A running container can test itself:

```bash
docker compose exec tunnel-client /tunnel-client doctor --config /etc/tunnel-client/config.yaml
```

Correct the check reported as failing. Research preview tunnels need release 3.0.0 or later. That self-test is the `doctor` command, pointed at `/etc/tunnel-client/config.yaml`.